Hannah keeps her main conversation on `claude-opus-4-7` and wrote `model: opus` in her design-review helper, expecting a different Opus version. The helper runs on `claude-opus-4-7` too.

This is how Claude Code resolves model aliases for subagents. By default, a subagent with an alias gets the version that alias points to. But when a family alias such as `opus` matches the family of the parent conversation's model, the subagent runs on the parent's model. It holds whether the alias sits in the definition's `model` field or in the per-invocation parameter Claude passes.

To get another version, Hannah puts a full model ID in the `model` field:

```yaml
---
name: design-reviewer
description: Reviews architecture proposals
model: claude-opus-5-5
---
```